Rootless Docker shows itself in the OpenShell quickstart for Claude Managed Agents (anthropics/claude-quickstarts) as `ControlSupervisorStartFailed`, with an exit roughly 15 seconds after `(creating)` is printed. Waiting does not help with this or any similar failure, because the work item is never retried and its session remains stuck. The user resolves the logged error and starts over with a new session. This applies whenever a non-zero exit comes from the per-work-item script, `on-work.sh`.